The broadcast control workstation is the second macOS Video SDK scenario listed by the Zoom plugin, a partner-built Claude plugin in the anthropics/knowledge-work-plugins GitHub repository. It is a host dashboard used for session moderation and for layout control. The scenario can also include command channels that carry runtime operator commands, and the plugin marks those channels as optional.